**`plugins.retrieve` and `plugins.update` in the Python SDK**

The Python SDK methods `client.beta.organization.claude_tag.bundles.plugins.retrieve` and `client.beta.organization.claude_tag.bundles.plugins.update` correspond to the two Bundle plugins endpoints of the beta Claude Tag API, for Claude Enterprise organizations only. The first gets the plugins of a Claude Tag Bundle, which gives Claude tools in Slack. The second replaces the Bundle's whole list and removes every plugin that you leave out. Both take the Bundle's `capp_` ID, and both results carry `plugin_ids`.

```python
client = anthropic.Anthropic()

result = client.beta.organization.claude_tag.bundles.plugins.retrieve(
    "capp_011CZkZjLP1cWxj5EtMmdgbq"
)

for plugin_id in result.plugin_ids:
    print(plugin_id)
```